**Q: Does the `--beta` flag of the Claude Platform CLI accept only one name? I need two.**

It handles more than one, in either of two forms. You can give a single flag a comma-separated list:

```
--beta feature1,feature2
```

Or you can repeat the flag, once for each feature:

```
--beta feature1 --beta feature2
```

Both enable multiple beta features, which are experimental Claude API features that haven't become part of the standard API. Here `feature1` and `feature2` are placeholders. Each feature's documentation states the exact name to use, typically in the pattern `feature-name-YYYY-MM-DD`. Keep in mind that betas may have different rate limits or pricing and may be deprecated or removed.